TheySaid's Claude plugin provides more than its tools for running usability tests and analyzing projects. Its tool list in the Claude marketplace also names `company_data`, `contact_list`, `contact_detail`, `org_documents` and `ping`. Two of these five share the `contact_` prefix. They sit alongside testing tools such as `launch_usability_test` and `get_test_results` in the same plugin.